If one admin tool reads activity records, looks up limits, reports consumption and spend, and manages workspaces on Claude Models on Google Cloud (Anthropic managed), all of those requests can share a single base address. The Activity Feed, the rate limit endpoints, the usage and cost endpoints, and the workspace endpoints are reached the same way, as is the beta Safety Cases API. The address form they all use is called the base URL without the workspace.